**My Promptfoo CSV has text like "[PASS] (1.45)" in the cells. How did the Claude Cookbook summarization notebook turn that into something I can chart?**

It used a small Python helper. In "Summarization with Claude" (August 7, 2024), each result cell in `data/results.csv` from the Promptfoo evaluation toolkit goes through a regular expression that captures the PASS or FAIL label and the decimal score in parentheses:

```python
import re

def extract_result(text):
    match = re.search(r"\[(PASS|FAIL)\]\s*\((\d+\.\d+)\)", str(text))
    if match:
        return match.group(1), float(match.group(2))
    return "UNKNOWN", 0.0
```

A matching cell comes back as a label plus a float. Any cell that doesn't fit the pattern returns `"UNKNOWN", 0.0` instead of raising an error, so a zero score can mean the text simply failed to parse.